**Q: I assume the example router for the Zoom plugin's `zoom-general` skill just hands back one skill name as a string. Is that right?**

No, it returns a structured object. In the Zoom plugin from Anthropic's knowledge-work-plugins repository, the exported `routeComplexQuery(query)` function runs `detectSignals`, `pickPrimarySkill`, `buildChain` and `validateDecision`, then returns a `RouteDecision` with six fields:

```ts
export interface RouteDecision {
  primarySkill: SkillId;
  chainedSkills: SkillId[];
  confidence: number;
  rationale: string[];
  needsClarification: string[];
  warnings: string[];
}
```

`SkillId` is the router's type for skill names. The `rationale` array holds three strings: `primary=` followed by the chosen skill, `signals=` followed by the JSON of the detected keyword signals, and `chained=` followed by the comma-joined chain, or `none` when the chain is empty.

```ts
const rationale = [
  `primary=${primarySkill}`,
  `signals=${JSON.stringify(signals)}`,
  `chained=${chainedSkills.join(',') || 'none'}`,
];
```